**I set `allowedChannelPlugins` to `[]` in our managed settings, so Claude Code channels are completely locked down now, correct?**

Not completely. An empty array blocks every channel plugin from the allowlist, but a user can still get around that block for local testing with `--dangerously-load-development-channels`, the flag for loading a channel under development.

To shut out the development flag as well for Team, Enterprise, and Console sign-ins, leave `channelsEnabled` unset instead of relying on the empty list. `channelsEnabled` is the master switch for channels, the research preview feature that lets MCP servers push messages into a running Claude Code session, while `allowedChannelPlugins` only chooses among plugins once channels are enabled.